**Which memory tool entries did the request send?**

The memory tool entries that a request sent for a Managed Agents agent on Amazon Bedrock can be read back in the same order the request gave them. When the request included no such entries, the result is an empty list. In the public beta Anthropic Terraform provider (`anthropics/anthropic`), this read-only list is found on the `anthropic_beta_bedrock_agent` data source, where it is the `configs` attribute of the memory toolset `memory_toolset_20261030`.

```text
tools.memory_toolset_20261030.configs   (Attributes List, read-only)
```